A platform engineer at a logistics firm, Adaeze, already collects telemetry from the Claude Code sessions of several teams. Her dashboards show activity, but she cannot tell which plan, seat type or provider a given record belongs to, and her manager keeps asking.

Claude Code 2.1.317 added four attributes to its OTel (OpenTelemetry) output:

```
anthropic.plan
anthropic.seat_type
anthropic.provider
anthropic.custom_base_url
```

The attributes were added to all three kinds of OTel data: metrics, events and spans. Once the teams run 2.1.317, Adaeze can read `anthropic.plan` for the plan, `anthropic.seat_type` for the seat type and `anthropic.provider` for the provider, with `anthropic.custom_base_url` as the fourth attribute beside them.